A small analytics startup has staff using sign-in with Claude every day through an OAuth app limited to its Claude Console organization. The developer plans to let outsiders in on Friday, though Anthropic hasn't yet approved the app.

That change would lock out colleagues. With signing in with Claude, a Beta Service, opening an unapproved app to other people leaves only test users able to sign in until Anthropic approves it. Organization members who aren't test users lose sign-in when the app is opened.

To keep key staff working, the developer can add up to 10 members as test users in the same save that opens the app. With 14 employees, the startup would choose 10, and the other four would wait for approval. Opening an app that Anthropic has already approved lets anyone sign in after a few minutes.